**Q: Our router sends one shared payload to several Claude models. If a model lacks async tools, I assume it just ignores those parts?**

That assumption will break your router. Async tools let you answer a slow tool call immediately and send the result later, and a model without them rejects the related request content. When the Models API shows `async_tools.supported` as `false` for a model, the request fails with a 400 error if it contains either of these:

- the `wait_20261101` tool
- a `tool_result` block with `status: "running"`

Have the router read `async_tools.supported` from each model's `capabilities` object and leave both items out for models reporting `false`. A `true` value clears this check only; other reasons, such as a call that can't be async, can still cause a rejection.